**Q: A coworker told me the brand-review skill in Anthropic's marketing plugin treats "blind spot" as a phrase to avoid. That seems like an ordinary expression to me. Is she right?**

A: She is right. The brand-review skill, found in the marketing plugin of Anthropic's knowledge-work-plugins repository, says to avoid ableist language as part of its inclusive language guidance, and "blind spot" is one of the three examples it gives. The other two are "crazy" and "lame". The skill reviews marketing content against brand voice, style guidelines and messaging standards, and this item is listed under terminology management, together with guidance on gender-neutral language and person-first language.